The dsar-response skill in Anthropic's privacy-legal plugin gives Claude an ordered procedure for a Data Subject Access Request (DSAR). Claude is told to classify the request type and check escalation triggers, routing the request before going further if any trigger fires. It then verifies identity, walks the systems list, analyzes exemptions and drafts the response. The instruction on output is "Do NOT send — human reviews and sends." The final step is to log the DSAR per the house process.